Claude Opus 5.6 is reached on the Claude API through the model ID `claude-opus-5-6`. Two phrasings produce that ID: the explicit "opus 5.6" and the single word "opus" with no version attached. A different version number changes the result; "opus 5", for instance, means `claude-opus-5`. The ID must match exactly, since constructed or guessed model IDs cause API errors.